`contentBlockDelta` is the event type in Amazon Bedrock's `converse_stream` output that holds the text Claude has generated. Each of these events contains a chunk meant for display to the user. For basic text generation, they are the only events an application needs to handle; others such as `messageStart` or `metadata` can be passed over. In Python, with `response` returned by `converse_stream`, the check looks like this:

```python
for event in response["stream"]:
    if "contentBlockDelta" in event:
        chunk = event["contentBlockDelta"]["delta"]["text"]
```